Comparing this quarter's earnings across the five largest cloud providers takes two things: up-to-date figures and nontrivial computation on them. With the Claude API, the figures come from the web search tool, and the computation comes from the code execution tool, where Claude writes Python to process, tabulate or visualize what the search returned. Any question with this double requirement fits the same design. Pairing `web_search` with `code_execution` in this way is called the research agent pattern.